During everyday use of Claude.ai, a freelance translator who has never connected any outside server or tool sees something that he suspects is a security problem. A web search leads him to the anthropics/claude-ai-mcp repository on GitHub, and he asks himself whether his concern fits there. The repository is about MCP (Model Context Protocol) integration in Claude.ai, and its security policy (SECURITY.md) has an "Out of Scope" list whose last item reads "General Claude.ai security issues unrelated to MCP". His concern involves no MCP server, tool or resource, so it matches that item and falls outside the policy's scope. The examples the policy gives as in scope all involve MCP, such as authentication or authorization bypass in MCP integrations.